The per-tool field `eager_input_streaming` is the replacement for the Claude API's `fine-grained-tool-streaming-2025-05-14` beta header as the way to enable fine-grained tool streaming (tool input sent without buffering or validation). The header still has an effect when a request sends it: every tool that leaves the field unset streams in the fine-grained mode. A tool with an explicit `eager_input_streaming: false` stays on buffered streaming regardless of the header.